**The compaction summary loses details I need later**

*Using compaction on demand with the Claude API for a coding agent. The default summary leaves out things like which files were already changed, and later turns need that. Can I influence what gets summarized?*

Yes. Compaction on demand, the beta feature where you request a summary of older turns that Claude writes on the server, lets you write your own summarization prompt. It is intended for your situation, where the default summary drops something a later turn needs.

Your prompt replaces the default one; it isn't added on top of it. Write it as a full set of instructions for the summary, including the list of changed files, rather than as one extra request.